**Two placement rules for `defer_loading`**

`defer_loading: true` delays a tool's loading until Claude discovers it through the Claude API's tool search tool, which Claude 4.5 and later models support. Two kinds of tools should go without it. The first is the tool search tool itself, which must never be deferred, so its entry stays as is:

```json
{"type": "tool_search_tool_regex_20251119", "name": "tool_search_tool_regex"}
```

The second is the 3–5 tools used most frequently. Leaving them non-deferred lets Claude call them without searching first.